**One schema, three languages: do we pass it around as a JSON string?**

*Our PHP, Ruby and Rust services all call Claude with the same schema. I figured each one sends a serialized string.*

No string is needed. With structured outputs, the feature that makes Claude's response follow a JSON schema you send, each SDK takes a raw schema in the language's own data form. PHP uses an associative array, Ruby a nested hash with symbol keys, and Rust a value from `serde_json`'s `json!` macro. One property looks like this in each:

```php
'email' => ['type' => 'string'],
```

```ruby
email: { type: "string" },
```

```rust
"email": { "type": "string" },
```

The destination is identical in all three: the `format` of the output config, which is `output_config.format` in the API request. Whatever the language, set `additionalProperties` to `false` on every object.